**`session.status_idle` is not a dependable approval signal with async tools**

`session.status_idle` is the event Claude Managed Agents emits when a session pauses for a tool confirmation. With async tools it might never come. In that setup the only thing waiting is the specific call that asks for confirmation, so a client cannot treat the idle event as its cue that a `user.tool_confirmation` is due.